**Which budget edits are allowed on an existing session?**

Terse version please. Raise it? Drop it? Add one?

**Answer:** For a Claude Managed Agents (beta) session, it depends on how the session was created:

- **Created with a budget:** you may change the cap, and you may remove it.
- **Cap already removed:** that step is one-way. The session will not accept a new cap afterward.
- **Created without a budget:** none can be added later.

In practice, set a budget at creation even when you are unsure of the right figure, because a cap that exists remains adjustable. If a job needs more room, changing the amount keeps a limit in place, while removing it leaves that session uncapped for good.